**"Repository not found or not accessible." in Claude Desktop on 3P**

"Repository not found or not accessible." means that a marketplace's host refused access or that the address is wrong, when a user adds a marketplace or plugin in Claude Desktop on third-party (3P). Before version 20.24353.0, the message reads "This marketplace could not be accessed. Private repositories are only supported using the GitHub owner/repo format." An administrator who wants users to have the plugins of a private marketplace adds it to `allowedPluginMarketplaces` with a marketplace credential.